A newly promoted engineering director at a game studio finds that her team's coding rules live in memory and habit, and that work with AI agents begins however each person likes. She wants a short principle to organize the coding phase around. Stage 3 (Build) of Anthropic's AI-native SDLC playbook, a guide to running the software development lifecycle with Claude, opens with one: "Nothing is implemented without an accepted plan. Institutional knowledge becomes files the agent reads, and the guardrails run as code rather than as habits."

Each part maps to a practice. The accepted plan comes from Claude Code plan mode and is committed as `plan.md`. The files include `CLAUDE.md`, which holds conventions and commands and is read at the start of every session, and skills that encode policy. The guardrails include hooks that block unsafe actions and a test suite Claude can run.